**Q: So I opened Claude Code this morning and saw "Your organization may apply global configuration to Claude Code". I'm fairly new here and don't want to break anything. Do I need to stop and contact IT?**

You can keep working. The message `Your organization may apply global configuration to Claude Code` is a notice for users on Team and Enterprise plans. Organizations on those plans can configure Claude Code centrally with server-managed settings, which an Owner edits in the claude.ai console and which Claude Code fetches automatically for users with an eligible credential on a supported platform. Don't confuse this notice with the security approval dialog, which asks certain sessions to accept delivered settings and exits Claude Code on rejection.